**Q: The names confuse me. Is `.with_streaming_response` how I get Claude's output as events in Python? And how is it different from `.with_raw_response`?**

No, streaming Claude's output as events is a separate feature of the Anthropic Python SDK. Both properties you named deal with the HTTP response itself, and they differ in when the body is read.

`.with_raw_response` reads the full body at the time you make the request. The exception is a method that streams its result, as happens with `stream=True`.

`.with_streaming_response` holds off until you ask for the body by calling a method such as `.read()`, `.iter_lines()`, or `.parse()`. It must be used as a context manager so that the response is reliably closed.